**Self-check quiz: handling refusals on Claude Platform**

A refusal is a response that a safety classifier declined, leaving no answer or only part of one. Try each item before reading its answer.

**1.** A Claude Messages API response from `claude-opus-5-5` has an `id`, `"type": "message"`, `"role": "assistant"`, `"content": []`, `"stop_reason": "refusal"`, `"stop_sequence": null`, and `usage` of 412 input tokens and 0 output tokens. Is it malformed?

*Answer:* It is well formed. A refusal keeps the usual message fields, and the empty `content` with 0 output tokens shows that this one came before any output.

**2.** In this Anthropic Python SDK code, where `response` is the result of `client.messages.create(...)`, what prints for a refusal whose `explanation` is `null`?

```python
if response.stop_reason == "refusal":
    details = response.stop_details
    explanation = details.explanation if details else None
    print(explanation or "This request was declined.")
else:
    for block in response.content:
        if block.type == "text":
            print(block.text)
```

*Answer:* "This request was declined." No text block is printed, because the loop over `response.content` sits in the `else` branch.

**3.** A Claude Managed Agents session goes idle. The idle event's `stop_details` has the type `refusal`, but its `stop_reason` does not. Was the turn refused?

*Answer:* Treat it as refused. A refusal ends the agent's turn and idles the session, and the type `refusal` in either field is enough.

**4.** A developer needs custom logic when retrying a refused Claude API request on another model. What should they use, and what cost can they avoid?

*Answer:* They write their own retry in place of server-side or client-side fallback, both of which are in beta. Redeeming fallback credit saves them from paying for a second cache write.